**I'm writing a parser for the auth types on Claude Tag Bundle credentials. How many are there, and can I treat the set as closed?**

Don't treat it as closed. `BetaClaudeTagBundleCredentialAuth`, the union type in the beta organization API that describes how a Claude Tag Bundle credential authenticates, has 11 listed members. Three of them are `BetaClaudeTagBundleCredentialBearerAuth`, `BetaClaudeTagBundleCredentialBasicAuth` and `BetaClaudeTagBundleCredentialAnthropicOIDCAuth`, and eight more complete the list. A response can still have a type that is not listed, so your parser needs a path for an auth type that it doesn't recognize.